Structured JSON for a Claude API request can start life as standard Java collections. For the object `{ "a": 1, "b": 2 }`, write `Map.of("a", 1, "b", 2)`. For the array `["Hello", "World"]`, write `List.of("Hello", "World")`. Nesting follows the same shape, so a map whose values are lists stands for `{ "a": [1, 2], "b": [3, 4] }`. The Anthropic Java SDK turns any of these collections into a JSON value through `JsonValue.from(...)`, a method of `com.anthropic.core.JsonValue`.

```java
JsonValue nested = JsonValue.from(
    Map.of("a", List.of(1, 2), "b", List.of(3, 4))
);
```